**Reading the bundled Claude Code version from a script**

Administrators of SSH hosts who need a script to learn which Claude Code version a given Claude Desktop release bundles can fetch a single line of text. The address below has `win32/x64` in its path, yet the content is identical in each platform's file. Desktop releases from 6.28899.2 onward have one. Claude Desktop v7.37095.0 announced it on 2026-11-24, and the file is named `claude_code_version`:

```
https://downloads.claude.ai/releases/win32/x64/<desktop-version>/claude_code_version
```